A `null` attestation comment in the Compliance API's Security posture results has several schema-defined explanations. A key lacking both `read:compliance_user_data` and `read:org_audit` gets `not_permitted`, with `attested_by` also `null`. A key created outside the organization, such as the parent's, corresponds to `requires_organization_key`, which retries cannot fix. An organization for which the endpoint returns no comments gets `not_enabled`. A failed read is `unavailable`; it might clear on a later request or persist until the customer acts. A successful read is `available`, where `null` means no comment or one saved moments ago. These values appear in `comments_status`, which can gain new values that clients treat as `unavailable`.